**Where should the request for more notes go?**

Asking Claude Opus 5.5 to write more notes between tool calls involves a choice of location. A developer who wants the instruction stated as part of the agent's setup puts it in the system prompt. One who wants it triggered by observed silence tracks the tool-calling steps that passed without a note and delivers it in a turn-scoped system message. Both routes target progress updates, a beta Claude API feature whose notes become rarer at higher effort and in long chains of tool calls.